**`phases`, `name`, and `description` in `workflow_run.created`**

In Claude Managed Agents (beta), the `workflow_run.created` event announces a workflow run, an execution of an agent-written multi-agent program. Its `phases` field is always present, though the list can be empty. A `description` is `null` when the workflow gives none:

```json
{ "id": "wrph_01Kd3b7c9", "name": "Reconcile the findings", "description": null }
```

The `name` and `description` of the run and its phases are text that the model wrote, so they can repeat words from your request. A run's `name` can also be one the server assigned.